A pull request for a restaurant shift-scheduling bot adds a setting to the shared request builder so that requests with edited history stop failing while the team measures them. The same builder serves live managers, and the bot runs on Claude Haiku 5.5.

The setting is `drop_block`, part of preserved thinking on the Claude API. When an earlier turn has been rewritten, later `thinking` blocks no longer match the conversation recorded in their `signature`; `drop_block` discards that reasoning, whereas `error` fails the request. For the three-arm eval experiment, which compares today's score, the current harness with `drop_block` and the fixed harness with `drop_block`, the setting belongs in the eval runner's configuration and never in production code. The reviewer should ask for it to be moved out of the request builder and into the runner, where it applies to both measured runs.